**What does "Verify issuer" do in the Connect workload wizard? Is it safe to click, and can I skip it?**

It is a dry run, and it is optional. When you set up Workload Identity Federation for the Claude API in the Claude Console, **Verify issuer** tests your issuer configuration before the wizard has created any resource. The check confirms that Anthropic can fetch the JWKS, your identity provider's public keys for verifying JWT signatures, from the URLs you typed, and that it can parse the result. Running it surfaces reachability problems and configuration mistakes early. The end-to-end test with a real token exchange is a separate, later step of the wizard.